**The 10,000-memory limit: what breaks and what keeps working**

The 10,000-memory limit applies separately to each memory store in Claude Managed Agents (beta). A store that has reached it rejects new memories by both routes: direct calls to `POST /v1/memory_stores/{memory_store_id}/memories`, and file writes by the agent to unmapped paths. The memories already stored are unaffected, and they can still be read and edited.